Revyl, once connected to Claude, offers several ways to look at an organization's apps. A user can list the organization's apps along with their latest builds. They can open the map of an app's screens and flows in Revyl Atlas, which is the team's shared record of how its software behaves. They can also check which device sessions are currently running.